# `BetaClaudeTagDeletedBundleTarget`

`BetaClaudeTagDeletedBundleTarget` is the object returned by Detach Bundle, a beta Claude Tag endpoint in the Claude API. It confirms that a Bundle was detached from a Slack channel or Slack workspace, and it arrives with HTTP status 200. An example body, with placeholder identifiers, looks like this:

```json
{
  "id": "id",
  "bundle_target_id": "bundle_target_id",
  "type": "bundle_target_deleted"
}
```